**Q: Looping over a Zoom Video SDK YUV420 frame by hand. I can use one index, `y * width + x`, for all three planes, yes?**

No, that index applies only to the Y (brightness) plane. The U and V (color) planes are each 1/4 resolution and share a different index, `(y / 2) * (width / 2) + (x / 2)`. The offset into the RGB output is the Y index times 3. The example in the Zoom plugin's Linux Video SDK guide, in Anthropic's knowledge-work-plugins repository, also casts the `char` buffer values to `unsigned char` when reading them:

```cpp
int yIndex = y * width + x;
int uvIndex = (y / 2) * (width / 2) + (x / 2);

int Y = (unsigned char)yBuffer[yIndex];
int U = (unsigned char)uBuffer[uvIndex];
int V = (unsigned char)vBuffer[uvIndex];

int rgbIndex = yIndex * 3;
```

Red, green and blue are then written at `rgbIndex + 0`, `rgbIndex + 1` and `rgbIndex + 2`.